**Where a plugin can keep user settings or persistent state**

When a Claude Code plugin needs behavior that users can configure, or state that persists, the plugin-dev plugin-settings reference points to a single kind of file. The advantages it lists are per-project settings, a simple format people can read, gitignored storage that stays friendly to version control, and parsing with ordinary bash tools. Structured values go in YAML, while freeform text goes in markdown within the same file. Plugins such as ralph-loop and multi-agent-swarm use this approach, known as the `.claude/plugin-name.local.md` pattern.